**Q: I passed `claude-opus-5-5` as a plain string when creating my agent. Why can't I compare the returned `model` to that string?**

The request and the response use different shapes. The Claude API's Create Agent endpoint for Managed Agents (`POST /v1/agents`, in beta, with `managed-agents-2026-04-01` in `anthropic-beta`) accepts either a model string or a configuration object, but the agent it returns holds `model` as a `BetaManagedAgentsModelConfig` object. The model identifier sits in `model.id`. Next to it are the settings `effort` (how hard Claude works on each inference call), `inference_geo` (the geographic region for inference) and `speed` (`"standard"` or `"fast"`). Read `model.id` when you want the identifier.

```json
{
  "model": {
    "id": "claude-opus-5-5",
    "effort": {"type": "high"},
    "speed": "standard"
  }
}
```